**Where does the ID for an outcome come from in Managed Agents?**

*I sent my agent an outcome with a description and a rubric, and now I'd like an identifier to keep in my logs. The payload I wrote has none. Do I get one back?*

You do. Claude Managed Agents (beta) echoes a `user.define_outcome` event back with two fields, `outcome_id` and `processed_at`. A payload you send can be just this:

```json
{
  "type": "user.define_outcome",
  "description": "Build a DCF model for Costco in .xlsx",
  "rubric": { "type": "file", "file_id": "file_01..." },
  "max_iterations": 5
}
```

Read `outcome_id` from the echoed event and log that value, along with `processed_at` if you want it too.